**Q: Which board approvals does the claude-for-legal written-consent skill say can skip a meeting?**

According to the purpose statement of the written-consent skill in Anthropic's corporate-legal plugin (GitHub repository anthropics/claude-for-legal), "Most routine board approvals don't need a meeting." The skill names five kinds that happen by unanimous written consent: officer appointments, equity grants, bank authorizations, contract approvals above the officer threshold, and intercompany arrangements. It describes its own job as drafting these quickly in the company's house format, finding the prior consent closest to what is needed, and flagging the actions that outside counsel should see before anyone signs.